**If Claude can see all my Function labs, can I skip the doctor's visit and just have it tell me what's wrong and how to treat it?**

Keep the appointment. With the Function integration, known in settings as the Function Health connector, Claude is designed to help you better understand and take ownership of your healthcare journey. It is not designed to provide medical advice, diagnoses, or treatment recommendations, and you should always consult your physician for medical decisions. Claude can summarize your lab results by category, show which health areas may need more attention, and bring up nutrition plans informed by your labs. The connector is available to Claude Pro, Max, and Ultra users in the United States.